**Q: I've administered multi-org platforms long enough to be wary of top-level changes that hit groups differently than expected. Before I alter a tenant setting in Claude for Government, can I see what it does to each organization?**

Yes. The tenant-level Config page in the Claude for Government admin portal includes a preview, which shows a tenant administrator how a change to a setting would affect each organization in the tenant. To get there, use the tenant view of the admin portal and go to **Settings > Config**. It is the same page where you set tenant-wide defaults for product behavior and lock settings so organizations can't change them, so the preview is close at hand when you are weighing a change.